The prerequisites list in the partner-built Zoom plugin's RTMS bot guide (Anthropic's knowledge-work-plugins repository) names what a Real-Time Media Streams bot needs: a Zoom app with RTMS features enabled, a webhook endpoint that uses HTTPS and is publicly accessible, event subscriptions to `meeting.rtms_started` and `meeting.rtms_stopped`, and either the RTMS SDK or a native WebSocket implementation. The scopes it lists are `meeting:read:admin` and `meeting:write:admin` (if triggering via API).